Writes to matter files and the practice-level CLAUDE.md are meant to wait for the user's approval in claude-for-legal's corporate-legal plugin. After dispatching on a subcommand, for example to create, switch or close a client matter, Claude is told to show what changed and get confirmation first. That requirement is step 4 of the instructions in the `matter-workspace` skill.